**Q: I always start TypeScript MCP servers with `createMcpExpressApp()`. Fine to keep that when adding Claude file transfers?**

No. `createMcpExpressApp()` adds `express.json()`, and a server that supports Claude file transfers shouldn't run a body parser on `/mcp` unless it needs one for lazy authentication. By default, that parser refuses a call over 100 KiB. Express can also log a call that the parser can't read, including its `requestState`, the value that your server returns in an upload's first call.

Use a plain Express app, as in this setup run with `@modelcontextprotocol/server` 2.4.0:

```ts
const app = express();
app.use(hostHeaderValidation(HOSTS), originValidation(HOSTS));
app.use("/mcp", signIn);
const handler = toNodeHandler(createMcpHandler(makeServer, { responseMode: "json" }));
app.all("/mcp", (req, res) => handler(req, res, req.body));
```

`HOSTS`, `signIn`, and `makeServer` are your host list, sign-in middleware, and server factory. The files extension is experimental.